**Edited the system prompt. Should I check anything after the next run?**

*I rewrote my Claude Managed Agents agent's system prompt, and it uses dynamic workflows. The next run finished. Is it worth paying for a turn to see the workflow when nothing looks broken?*

Yes, the first run after a change to the agent's system prompt is a moment when reading the workflow is worthwhile. Two other signals call for it in Managed Agents (beta): no thread is created while a phase is open, or results differ from run to run.

Wait until the work is done and no run is open, then ask the agent in a `user.message` to print the workflow. The turn is paid and the output is the agent's copy, so check its phase names against that run's `workflow_run.created`.